A copy editor reading an aesthetic statement written for a book-fair poster notices that the same point about contrasting colors shows up in three paragraphs. He asks whether the instructions Claude follows for such statements allow that.

They discourage it. The canvas-design skill in Anthropic's anthropics/skills repository calls the statement a design philosophy and lists "Avoid redundancy" among its critical guidelines. Each design aspect should be mentioned once. The guideline names three areas where points shouldn't be repeated, which are color theory, spatial relationships and typographic principles, and it makes one exception: "unless adding new depth." The editor's test is whether the second and third mentions of color say something the first did not. If they only restate it, they go against the guideline. Craftsmanship is handled differently, since a separate guideline in the same skill requires it to be stressed multiple times.